**cosign wants an OIDC issuer and a certificate identity. What values apply to Anthropic's MCP tunnel releases, and are they fixed forever?**

Pass these two flags to both `cosign verify` and `cosign verify-attestation` (cosign 3 or later) when you check a Claude Enterprise MCP tunnel release:

```bash
--certificate-identity-regexp '^https://github\.com/anthropics/(mcp-gateway|tunnel)/\.github/workflows/publish\.yml@refs/heads/main$' \
--certificate-oidc-issuer https://token.actions.githubusercontent.com
```

The pattern accepts the `publish.yml` workflow on `refs/heads/main` under either `anthropics/mcp-gateway` or `anthropics/tunnel`. The same pair of flags covers the Helm chart, the `tunnel-gateway` image, and the `tunnel-client` image.

Don't treat the identity as permanent. If the signing identity changes, the MCP tunnel releases page gives the new value for `--certificate-identity-regexp`. That page is also where you take the chart version and the three digests from.